**Q: We use Claude Desktop through a third-party provider. In WSL sessions the Connectors item is grayed out. I was told connectors simply don't work with WSL. Still true?**

That depends on your version. With a third-party provider, the **Connectors** entry in the **+** menu is grayed out in Claude Code Desktop WSL sessions (sessions running inside a WSL 2 distribution on Windows) before Claude Desktop v7.37095.0. From v7.37095.0 on, you can use it. No setting turns it on, so an earlier version needs an update:

- Select **Help > Check for Updates…**.
- If that item isn't there, ask your administrator to update Desktop.
- If you installed from the Microsoft Store, update in the Store.